**Which machines can host a remote Claude Code session from Desktop**

A first check for any candidate dev box or VM is whether `ssh` from a terminal on your own computer logs you in to it, because that login is a prerequisite. Next, confirm that it is an x86_64 or arm64 machine running Linux, macOS, or Windows and that it satisfies the system requirements. A Windows host is allowed, with some differences in behavior. These are the login and platform conditions for starting an SSH session in Claude Desktop.